After a developer at a pet insurance quoting site switched the sort order in his script, its requests for Anthropic's flagged cases began failing with a 400 error. The script writes a paging token to its database and reuses it each morning as a bookmark.

The token is `next_page` from the Safety Cases API (in beta, part of the Compliance API), and it isn't a bookmark. It works only within one list result, and the API refuses it with a 400 error if the filters or the order differ. A polling job should send `next_page` as `page` while it walks through a single listing, then discard it when the run ends. The value to carry between runs is the largest `updated_at` read so far, sent as `updated_at[gte]` on the next request.